At a community garden network, gifts are tracked in a donor database, grant files sit on a shared drive, and budgets are somewhere else again. Amara, the director, keeps the whole layout in her head and wants it written down where Claude can use it.

The `/where-things-live` skill in Claude for Nonprofits, used in Claude Cowork, builds that map. Claude asks Amara where each kind of record is kept, displays the whole map in the chat, and then confirms that it is saved to memory. She should review all of it when it appears and correct any wrong location. Claude saves only the name of the tool or place for each record, and no details from the records themselves. Saving the map for later chats requires memory turned on and a task that runs in the cloud.